**Resend, resize, rewrite or report: sorting a failed JSON outputs request**

When a Claude API request with JSON outputs (structured outputs applied to the response through a JSON schema) goes wrong on a supported model such as `claude-haiku-5-5`, the symptom points to one of four actions.

**Resend unchanged, later.** This suits a 429 or 529 error that arrives before Claude runs. Such errors can occur while the API compiles the schema.

**Resize the limit.** JSON that is cut off with `stop_reason: "max_tokens"` needs a retry with a higher `max_tokens`. Allow roughly double the output you expect, with thinking included in the estimate. Thinking is on by default for many models and its tokens count toward the limit. Output the response doesn't return can use it up as well.

**Rewrite the schema.** Three symptoms call for an edit:

- *A 400 error rejects the schema.* Remove unsupported features and any nonstandard keyword named in the error. Most SDK helpers can transform unsupported constraints for you.
- *A field is returned as an empty object.* Spell out the object's keys. If you can't know them ahead of time, model the field as an array.
- *An array holds one item when more were expected.* Check whether each item ends in long free text, such as a comment. Require that property, allow `null` if the input might not supply it, and add a short required property after it.

**Report it.** If the schema is valid and problems continue, contact support through support.claude.com and include the schema definition.